# Anatomy of a replay in Claude API message threads

A message thread (beta) stores a conversation on Anthropic's servers for a short time, so a client can send only the new turn. Two request shapes exist. A create request carries the full conversation, `system` and `tools`, plus this field:

```json
"thread": {"type": "create"}
```

A continue request carries only the messages since the previous response and points back to that response:

```json
"thread": {"type": "continue", "previous_message_id": "<previous id>"}
```

The SDK thread helper chooses between these shapes. Turn one is a create request, and later turns are continue requests without `system` or `tools`. Every request that uses the thread gets the `message-threads-2026-08-12` beta header from the helper.

A replay is a fresh create request that resends the whole conversation. The helper performs one replay when a continue request fails with `thread_not_found`, `thread_already_continued` or `thread_continue_in_flight`. Two other codes get no replay: `thread_fingerprint_mismatch` and `thread_unsupported_request` are passed to the application's code.

The replayed body differs from a plain concatenation of past requests in one respect. Earlier turns lose their `cache_control` breakpoints, which the helper removes whenever it sends those turns again. The first turn of a fork, the copy made with `thread.fork()`, is treated the same way. The newest messages, `system`, `tools` and the top-level `cache_control` are sent exactly as the application supplied them.

Async tools leave two kinds of block in a conversation that a replay carries unchanged. One is a `tool_result` block with `status: "running"`, and the other is a later block for such a call. Both go out in the replay in the form that the application first sent.